If you are unsure what Claude can reach or how it could help with your job, put the question to Claude itself. Asking "What can you access from here?" covers its access, and "What do you know about me, and what sorts of things can you do for my work?" covers its knowledge and abilities. In Claude Tag, the simplest place to ask these is a direct message (DM) with Claude.